Priya makes beeswax candles at her kitchen table and has just opened an Etsy shop. She has no idea which words buyers type when they look for something like hers, and she keeps losing the good phrases she does stumble on.

Keyword Research for Etsy, a plugin in the Claude marketplace, is built for this kind of work: researching Etsy keywords, tags and niches. Its listing describes four jobs. It finds phrases for the seller's product, compares estimated searches with competing listings on one map, shows what top listings use, and saves the good phrases to the seller's own keyword list. For Priya, the map sets demand against crowding for each candle phrase, and the list keeps her picks in one place. She gets it through the "Add to Claude" button on the plugin's marketplace page.